A retired teacher, Gwen, is about to list her first knitted baby blankets on Etsy. She knows what the yarn costs and what she would like to earn on each blanket, but not what number to put on the listing. She also wants to know the lowest price at which she would not lose money.

In the Product Pricing for Etsy plugin from the Claude marketplace, `price-for-target-profit` works backward from the goal. It works out the Etsy price needed to earn a chosen profit or margin after all fees and costs. Gwen chooses the profit or margin, and the skill finds the price that delivers it.

The listing says to use it when a seller asks what to charge, how to price an item, the minimum price, or break-even on Etsy. Break-even, the price at which a sale just covers its fees and costs, answers Gwen's second question.